While writing a credits slide for a class project built on Anthropic's example skills, a university student wants to name two image-related components correctly, with versions, years and license. The `THIRD_PARTY_NOTICES.md` file in the GitHub repository anthropics/skills gives both entries under the heading "BSD 2-Clause License":

- **imageio 2.37.0**, Copyright (c) 2014-2022, imageio developers
- **imageio-ffmpeg 0.6.0**, Copyright (c) 2019-2025, imageio

The two differ in small ways that he should copy exactly. imageio 2.37.0 is credited to "imageio developers" for 2014-2022, while imageio-ffmpeg 0.6.0 is credited to "imageio" for 2019-2025. Both share the same license, whose text is reproduced directly below the entries. The notices describe these as third-party software that may be contained in portions of the product. Despite its name, imageio-ffmpeg is not listed with FFmpeg 7.0.2, which appears separately under the GNU General Public License v3.0.